# Evaluating Claude Security: questions from an engineering lead

**What does it do?**
Claude Security keeps watch over codebases for security vulnerabilities, tracks every finding until it is fixed, and suggests targeted software patches. It is built into Claude.ai.

**What gap does it fill?**
Most engineering teams don't have enough reviewer-hours or the skills to identify sophisticated vulnerabilities across every change, and many issues are easy to miss without a security-focused mindset. Claude Security scans the code, surfaces the issues that matter, and proposes patches for you or your team to review and apply.

**Who can get it?**
It is a beta feature for Claude Enterprise accounts.

**Which models run it, and is special access needed?**
It draws on Anthropic's full family of models, including Claude Mythos. You do not need access to the Cyber Verification Program.

**How is it priced?**
You pay the direct token cost of scans, with no platform fee on top. If your Enterprise plan has Standard and Premium seats, usage credits must be turned on first.

**What drives the bill, and can it be capped?**
Two things drive cost: how large the repositories are and how often they change. Set spend limits in line with expected usage. After Claude Security is enabled, a separate spend limit for the feature itself becomes available.

**Can findings reach the tools we already use?**
Yes. Findings can be exported into your own tracking and notification systems with the Claude Security API, the Claude Security connector, or webhooks.